**Telling an allowed failure from a scan warning**

A reviewer who reads content scan results through the Claude Enterprise Plugins API cannot see whether a failed scan was allowed in claude.ai, because nothing in the response marks that action. An allowed failure and an ordinary warning can both appear as the same assessment, `warn`, inside `content_scan`. Watching the object for a change does not always help either: when a version's scan is at `warn` to begin with, allowing that version leaves its `content_scan` untouched.